**Side by side: the two eligibility statuses of Claude strict tool use**

Strict tool use (`strict: true` on a tool definition) holds Claude's tool inputs to a JSON Schema. It has two separate data-handling statuses, one for zero data retention (ZDR) and one for HIPAA. Each has its own condition, so they are best read in parallel.

| | Zero data retention | HIPAA |
| --- | --- | --- |
| Status | Eligible (qualified) | Eligible |
| Condition | Restrictions apply to Covered Models | Protected health information (PHI) must stay out of JSON schema definitions |
| Endpoint | `/v1/messages` | `/v1/messages` |

The bottom row is identical in both columns. These terms are stated for `/v1/messages`, the Messages API endpoint, and that API is where every model offers strict tool use.

The ZDR condition concerns which model handles the request. The feature's availability on all models therefore doesn't settle the ZDR question, because the status is qualified and Covered Models face restrictions.

The HIPAA condition concerns what the developer writes into a tool definition. It follows from how the API stores things. Compiled schemas go into a cache that is separate from message content, and that cache lacks the PHI protections that prompts and responses receive. For this reason PHI is barred from tool schemas while the feature as a whole remains eligible for HIPAA readiness.

Meeting one condition doesn't meet the other. A schema with no PHI in it answers the HIPAA requirement and leaves the Covered Models restrictions in place. Likewise, the choice of model does nothing to make PHI acceptable inside a schema.